**Reset usage limits in Claude for Government**

**Reset usage limits**, in the **…** menu on a user's card on the Claude for Government **Users** page, clears what the user has used of both the 5-hour and 7-day spend limits so they can continue working immediately. Their usage remains visible on the **Analytics** page. The action appears only while the **Let organizations manage their own seat tiers** setting is on, which a tenant administrator can change, and it does not work for users on Anthropic-managed tiers.